The onboarding template in the email-sequence skill of Anthropic's Marketing plugin calls for 5-7 emails over 14-21 days. It opens with a welcome that sets expectations, then offers a quick win to demonstrate value and a core feature deep dive. Next come an advanced feature or integration, social proof and community, and a check-in with a feedback request. The last step is an upgrade prompt or next steps. Claude is told to adapt the template's length and content to the user's goal and audience.